# Incident review (hypothetical): a batch script that ran on the wrong credential

**Setting.** An app uses Linked billing, part of Claude Platform OAuth, a Beta Service whose behavior can change. Each linked customer has an OAuth access token that can bill only that customer. A nightly script in one customer's container set `ANTHROPIC_AUTH_TOKEN` to that token and called Claude through the `ant` CLI.

**What happened.** A new base image exported `ANTHROPIC_API_KEY`. The next night's usage was billed to the app's developer instead of the customer.

**Cause.** With both variables present, the `ant` CLI sends the key in place of the token. The Claude API authenticated each request with that key, so the token's limit to one customer did not apply. The requests named no customer either, and Anthropic bills such a request to the developer.

**First fix.** The script now removes the key before it runs the CLI:

```bash
unset ANTHROPIC_API_KEY
```

**Second fix.** Because a later image could bring the key back, every request from the container now carries three items together:

1. the `anthropic-user-profile-id` header, which names the customer's user profile
2. `billing_policy` with `bill_to: "user_profile"`
3. the `user-profiles-billing-2026-10-01` beta header

If the key goes out again with this guard in place, the request either fails or bills the customer that the header names.

**A shortcut the team rejected.** One engineer proposed adding only the `anthropic-user-profile-id` header. That would not have changed the bill: a request that goes out with the key and the header alone is still billed to the developer, exactly like one that carries neither the header nor `bill_to`.